**Q: My understanding is that once the explorer agents in `/feature-dev` report back, Claude still opens the files they flagged and reads them itself. Is that how it works?**

Yes. In Phase 2 (Codebase Exploration) of Anthropic's Feature Development Plugin, the `code-explorer` agents return comprehensive analyses that include key files to read. According to the plugin's README, the workflow then has Claude read all the identified files to build deep understanding and present a comprehensive summary of findings. The README's example output lists similar features that were found, followed by key files like these:

```
Key files to understand:
- src/auth/AuthService.ts:45 - Core authentication logic
- src/middleware/authMiddleware.ts:12 - Request authentication
- src/config/security.ts:8 - Security configuration
```